# Worked example: the first hour after connecting HubSpot to Claude Tag

Dana, an admin, creates a private app in HubSpot, enters its token in Claude Tag's HubSpot connect form, and saves the connector. It is the first HubSpot credential that her organization has added from the **Claude's connectors** tab, and she did nothing to narrow its reach beforehand.

**Where is the connector on?** It is on in every workspace and channel, starting at the moment she saved it. That is how Claude Tag treats the first credential added for a service from that tab. Had Dana wanted a smaller footprint, the time to look into where the connector applies was before saving.

**How does she confirm that it works?** She picks a channel where the connector is on, opens a new thread, and sends:

```text
@Claude what can you access from this channel?
```

HubSpot is in the list that Claude returns, which tells her the connector is live.

**What about conversations already under way?** Her colleague Raj has a thread about a deal that he started the day before. New threads pick up the connector on their own, but his is an existing thread, so he asks for the service by name: "@Claude use HubSpot to check the state of this deal."

**What does HubSpot record?** Dana opens HubSpot's audit log later. The private app that she created for Claude Tag acts as its own identity there, so that is the identity she looks for.